**Q: I've always assumed a Claude response holds at most one tool call, so I take the first and move on. A colleague flagged it in review. Is she right?**

She is. If Claude has several independent calls to make, it might put multiple `tool_use` blocks, each a separate tool request, into one Claude API response. These are parallel tool calls. Code that picks only the first block leaves the others unanswered, so an agentic loop has to walk all of `response.content`. With the Anthropic Python SDK:

```python
for block in response.content:
    if block.type == "tool_use":
        result = run_tool(block.name, block.input)
        # Build a tool_result block for this call here.
```

`run_tool` stands for your own function that executes a tool. The type check matters because the content can include text blocks too.